**Q: I run a small startup, and I'm curious what the founder-focused track at Anthropic's Extended event in San Francisco was meant to cover.**

That track was the Founder stage at Code with Claude: Extended San Francisco on May 7, 2026. It featured founders and technical leaders from startups built on Claude. They were billed as walking through three things: the bets they made, the road from prototype to first revenue, and the judgement calls they had made. Anthropic framed the stage with this claim: "When anyone can build, the founder's edge is knowing what to build and sticking with it."